**Three Claude Cowork marketing workflows compared**

Anthropic's on-demand webinar "How Anthropic's marketing team uses Claude Cowork" demonstrates a morning briefing, a Google Ads search term audit, and a live reporting dashboard. As Anthropic describes them, the three differ in what they draw on, in what they produce, and in what a person does with them.

| Workflow | What it does | Role of the person |
|---|---|---|
| Morning briefing | Runs on a schedule and pulls from Slack, Gmail, and ad platforms overnight | Finds the day's priorities waiting on sitting down |
| Search term audit | Mines a Google Ads account and flags negatives with reasoning | Gives approval before anything is changed |
| Live reporting dashboard | Offers drill-downs by channel | Opens it instead of re-pulling numbers |

On inputs, the briefing combines several services, since it reads from Slack, from Gmail, and from the ad platforms. The search term audit is described as working on the user's Google Ads account.

Timing also separates them. The briefing does its work during the night, ahead of the workday. The dashboard is live, and a team opens it in place of pulling the same numbers again.

Only the search term audit is described with an approval step. It supplies its reasoning along with the negatives it flags, and it "waits for your approval before changing anything." The dashboard, for its part, is the one presented as something a team uses, and team members can drill down into it by channel.